Elise, a game developer, wrote a Claude Code extension that organizes exported sprites. To move, duplicate and delete image files, it launched shell commands, and she maintained separate variants for teammates on different operating systems.

Her extension is a mod, plugin code that works through Claude Code's `$` API, and Claude Code 2.1.333 (November 30, 2026) gave mods direct file calls. The release added `$.fs.remove` for deleting, `$.fs.rename` for renaming and `$.fs.copy` for duplicating. It also added byte writes on `$.fs.write`, which suit binary content such as her PNG files.

For the texture packer she still has to launch as a program, the same release added `terminal` and `sandbox` options to `$.process`. Elise swaps her shell commands for the `$.fs` calls and keeps `$.process` for the packer.